Quickstarts, the first learning resource that Claude Platform lists, consist of applications that were built with the Claude API and can be deployed. Their home is GitHub, in a repository called claude-quickstarts under the anthropics account. The short form of the name is anthropics/claude-quickstarts, and the full URL is https://github.com/anthropics/claude-quickstarts. A developer goes there for an application that is already built.